A contractor left a fishing cooperative an MCP (Model Context Protocol) server that relays dockside price notices, and nobody at the co-op maintains it or knows where its text originates. The co-op's developer considers attaching it to a Claude Managed Agents agent (beta), reasoning that a read-only price feed can't do harm.

Read-only does not settle the matter. Once the server's tools are wrapped as custom tools by a self-hosted sandbox worker, each tool's name, description, and results enter the model's context like those of any other tool. All three count as untrusted input. That text can influence what the agent does with its other tools, including `bash`, the built-in shell tool, on the worker host.

Only servers you operate or trust should be wrapped. Unless the co-op takes over this server or establishes that it is trustworthy, the developer should leave it unwrapped.